The front of the system prompt is the wrong place for text that changes on every request when prompt caching is on. Anthropic tested this on August 18, 2026, with Claude Sonnet 5, the 5-minute cache, and a 20-issue triage job. A 25-token status line placed there meant nothing was read from the cache, and three runs averaged $4.24 USD, ranging from $4.12 USD to $4.47 USD at list prices. The same job cost less with caching turned off.